# Design note: a CI gate that validates Git marketplaces

**Purpose.** Before a marketplace is connected to a Claude Enterprise organization, this gate checks its content with the Plugins API validation endpoints, `validate_repository` and `validate_archive`.

**Throughput.** The two endpoints share a limit of 10 requests per minute per organization. A validation also counts as a read, so it consumes part of the 300 per minute that all `GET` endpoints use. The API checks both limits before it reads the request body. The gate therefore runs validations through one queue spaced at least six seconds apart. Updating a marketplace afterward is a write and falls under the 60-per-minute limit, along with creating plugins or versions, changing the served version, deleting, and setting or removing installation settings.

**Keys.** Giving each pipeline its own key was rejected as a way to gain throughput, because counting spans every key in the organization. These limits stand apart from the organization's other Admin API limits. For lookups that pass `organization_id`, the charge goes to the organization where the key was created, and a key with no organization of its own is charged to the parent.

**Archive size.** Validation bodies above 32 MB return `413`, so larger content is validated by repository URL or trimmed.

**Treating `400` as a gate defect.** Problems with marketplace content appear in the report. A `400` concerns the request or its context: invalid input, an unrecognized query parameter, an operation that does not apply to the plugin or marketplace, or an organization that is not Claude Enterprise (`this endpoint is not supported for this organization type`). A request lacking the `ce-plugins-2026-09-01` beta also gets `400` for a missing or invalid `anthropic-version`, an unknown beta, an inaccessible beta, or two conflicting betas. The gate stops on `400` and does not retry.